An e-learning company labeled all of its claude.ai projects by course. The developer now sees that one project, which an instructor upgraded in mid-November 2026, has no course label, while the archived original still had been labeled properly beforehand.

An upgrade archives the classic project and creates an upgraded project in the new projects experience, with its own ID. The upgraded project normally gets the classic project's tags. There is a dated exception: projects upgraded on or before November 30, 2026, might need their tags added again.

The developer checks the tags on projects upgraded by that date and re-adds any missing ones through the project tag endpoints (beta). He uses the upgraded project's ID for this, since a tag set with the classic ID after the upgrade stays on the classic project and doesn't reach the upgraded one.